tinyfish-web is the component of the TinyFish plugin for Claude that picks the right TinyFish tool for a web task. It applies when a request involves the live web. Such requests include searching, reading pages, extracting data, filling forms, automating a site, and working in a logged-in app.